A one-time export captures only what the Compliance API still holds at that moment. By then retention may have removed conversations, and a user may have deleted a chat or remote session, ending access to its message content. Captured local sessions are the exception to user deletion: they survive removal of the conversation or of the scheduled shortcut, meaning the saved, scheduled prompt, behind it. This is why Claude Enterprise exports of Claude in Chrome side panel and shortcut conversations belong on a regular schedule.